**Once compaction pauses, can I throw away my old message history?**

*I've assumed a pause means the summary exists, so my code clears the earlier messages immediately.*

Check the summary first. With `pause_after_compaction` enabled on the `compact_20260112` edit (threshold compaction in the Claude Messages API, beta header `compact-2026-01-12`), the API pauses even when it writes no summary. The `compaction` block, which normally holds the summary of older context, then has empty content. The empty value appears differently by language:

| Where | Field | Empty value |
| --- | --- | --- |
| API JSON | `content` | `null` |
| Python | `content` | `None` |
| Ruby | `content` | `nil` |
| Java | `content` | `Optional.empty()` |
| Go | `Content` | `""` |

C# also names the field `Content`. When no summary was written, nothing stands in for the history, so keep the original messages when you continue.